**We run Claude Haiku 4.5 across Google Cloud, Microsoft Foundry and Claude Platform on AWS, and our config has a different model string for some of them. How many new strings do we need for Claude Haiku 5.5?**

Just one. All of those platforms call Claude Haiku 5.5 `claude-haiku-5-5`. These are the Claude Haiku 4.5 IDs to search your config for:

| Platform | Old Claude Haiku 4.5 ID |
| --- | --- |
| Claude Platform on AWS | `claude-haiku-4-5` |
| Microsoft Foundry | `claude-haiku-4-5` |
| Claude Models on Google Cloud (Anthropic managed) | `claude-haiku-4-5-20251001` |
| Claude Models on Google Cloud (Google managed) | `claude-haiku-4-5@20251001` |

The Google managed ID loses its `@` date in the move. Amazon Bedrock is a separate case with its own prefixed IDs.